**`predefined_agents` threads: own, caller, and session lists**

An agent in the `predefined_agents` list of `subagents` runs its `web_search` and `web_fetch` calls under every domain list that applies to its thread. In a Claude Managed Agents (beta) multiagent session, these per-tool lists come from three places:

- the listed agent's own `allowed_domains` and `blocked_domains`
- the lists of any agent that called it
- the current lists of the agent that the session runs

All three sets are enforced at the same time.